**What exactly goes into scope_id?**

*Newbie here. Is it the environment ID, the agent ID, or just the random-looking tail of the session ID? I'm listing files for Claude Managed Agents.*

Use the whole session ID, exactly as `sessions.create()` returned it. It looks like `sesn_011CZx...`, and the Files API validates the prefix, so don't trim or reformat the string. In TypeScript, the easy way is to pass the property from the created session object:

```ts
const files = client.beta.files.list({
  scope_id: session.id,
  betas: ["managed-agents-2026-04-01"],
});
```

If the ID passes through a database or a queue first, store it verbatim. The `betas` value is there because `scope_id` filtering requires that beta header.